`DocumentBlockParam` is the Anthropic Java SDK class used to reference a Claude Files API upload from a message. Its builder has a `fileSource(...)` method that takes the file's ID, which is available as `id()` on the `FileMetadata` returned by `client.files().upload(...)`. The upload call needs SDK 2.56.0 or later and no beta header. If the file has expired, a message that references it fails.

```java
FileMetadata meta = client.files().upload(
    FileUploadParams.builder()
        .file(Paths.get("/path/to/doc.pdf"))
        .build());

DocumentBlockParam doc = DocumentBlockParam.builder()
    .fileSource(meta.id())
    .build();
```